Creating and deleting a whiteboard in Zoom correspond to the APIs Create a new whiteboard and Delete a whiteboard. One classic OAuth scope lists this pair as its only associated APIs, under the description "Update or trash my whiteboard". That scope is `whiteboard:write`, as recorded in the oauth skill of the partner-built Zoom plugin from Anthropic's knowledge-work-plugins repository on GitHub.